**Forum thread: "My Claude bot killed a long job and loses what I type"**

> I built a Python chat bot on Anthropic's async tool tutorial loop (Messages API, slow tools in the background). During an API overload it quit and my job died. Also, text that I add while a job runs goes missing.

**Accepted answer**

Both symptoms match how that program is written.

The client is `anthropic.Anthropic(max_retries=10)`. Those retries normally last under a minute, more if the API states a wait time. Once the last one fails, or the error is one that the SDK doesn't retry, the loop ends and the cleanup function runs. After building the closing results in `unsent`, it finishes like this:

```python
running.clear()
packages.clear()
stop.set()
executor.shutdown(wait=False, cancel_futures=True)
if unsent:
    add_results(unsent)
```

It empties its records of running calls, halts the background work, and adds results to `messages` only if there are any. That is where your job went. To outlast an overload, catch overload and connection errors yourself and send the request again while calls are running, with a delay between attempts and a cap on them.

The missing text comes from this helper:

```python
def add_results(results: list[ToolResultBlockParam]) -> None:
    if last_results:
        messages.pop()
    for result in results:
        last_results[result["tool_use_id"]] = result
    messages.append({"role": "user", "content": list(last_results.values())})
```

The program was written for one user message at the start, so the helper rebuilds the last message from results alone. Keep your text in separate storage and let the helper assemble each `user` message, placing the text after the results. Stop waiting as soon as the user writes, whether the loop is holding a `wait` call or Claude has already ended its turn.